"Ask your IT team to fix the configured SSH program" is the card that Claude Desktop on Windows shows when `sshTransport` is `system-openssh` and the OpenSSH client named in `sshClientPath` doesn't meet one of the app's conditions, such as folder, version, or source of the settings. Connections fail in that case. Select **View details** on the card and read the `Claude needs:` line. If the line is missing, or names only Microsoft's OpenSSH, read `ssh.log` in the logs directory.